`chat_cowork_unified` is a product value in the Claude API's beta Get Cost By Dimension endpoint (`GET /v1/organizations/analytics/cost`). It stands for Chat and Cowork unified, meaning Cowork's features inside claude.ai chat. When a member has it turned on, that member's chat and Cowork usage is reported under `chat_cowork_unified` in place of `chat` or `cowork`. The endpoint accepts the value as a filter only where Chat and Cowork unified is available.